**deal-team-summary (Corporate Legal plugin)**

deal-team-summary, a component of the Corporate Legal plugin in the Claude marketplace, aggregates diligence findings into a deal team briefing. The plugin's listing says that the briefing is pitched to its audience: leadership gets an executive summary and the team gets a working summary. The component is meant to be used when a user says something like "brief the deal team".